After a rebrand, Kwame's company has one domain entry in its Claude setup that needs editing and another that is obsolete. He wants his Rust admin utility to touch those two entries and leave the rest alone.

The Anthropic Rust SDK addresses each domain of a Claude Tag bundle individually through the beta accessor `client.beta().organization().claude_tag().bundles().domains()`. The path for one entry is `/v1/organizations/claude_tag/bundles/{bundle_id}/domains/{domain_id}`.

- `retrieve(DomainRetrieveParams)` sends `GET` and returns `BetaClaudeTagBundleDomain`.
- `update(DomainUpdateParams)` sends `POST` and also returns `BetaClaudeTagBundleDomain`.
- `delete(DomainDeleteParams)` sends `DELETE` and returns `BetaClaudeTagDeletedBundleDomain`.

Kwame can call `retrieve` on each entry to confirm that he has the right one, `update` the first, and `delete` the second. The update is a `POST` to the item path, and the delete result has its own type.